**Four Unanswered Questions Compared**

Every group in the onboarding interview of Anthropic's Claude for Manufacturing plugin can be deferred, and nothing blocks setup. The consequences differ from one missing answer to the next.

| Item | What is asked | Result without an answer |
|---|---|---|
| Report depth | Summary first, or full detail straight away, in NCRs (nonconformance reports) and 8Ds (structured problem-solving reports) | Treated as `full` |
| Variance-flag threshold | How far apart two estimates of the same operation can be before they are flagged | 15% default, labelled as not plant-set |
| Cutting data | Surface speed (SFM) and chip load (inch per tooth) per material and tool class, or the name of the plant's Fusion tool library | Hours from a drawing are labelled as library defaults |
| Capability profile | Materials, processes, size envelope, tolerance, certifications | Bid/no-bid becomes a constraint-free recommendation and must say so |

Report depth is one optional question, recorded as `summary-first` or `full`. The variance threshold is asked beside a stale interval, a number of days that states how old a cost or an actual can be before the plant stops trusting it.

Cutting data has a middle case. An estimator may offer a ballpark, which is recorded as `assumed` and never as plant data.

The interview guide calls a missing capability profile "a real loss." That profile feeds the manufacturability check and the bid/no-bid recommendation in the `customer-inquiry-intake` skill. It lists materials run and explicitly not run, processes in-house and outside, the largest thing that fits the machines, and certifications with expiry dates where relevant. It also records the tightest tolerance by process, which must be demonstrated and not aspirational, since it is the basis for declining work.